**Who removes thinking that a fallback model can't read**

After a refused request moves to another model, earlier turns may contain thinking blocks that the new model is unable to read. The Claude API drops those blocks itself. On the SDK side, the beta client-side refusal fallback middleware forwards them as they are, so long as they sit in turns without a `fallback` block, the block that records a handover between models.